**Tool calls that have to pass an IP filter**

For tool calls from Anthropic to reach an MCP server whose firewall or allowlist limits connections from Anthropic services, the filter has to admit the addresses those calls come from. That step alone doesn't keep out other Anthropic customers, since all of them use the same source addresses, so it shouldn't be the server's sole access check. The entries to add are Anthropic's outbound IP addresses:

```text
160.79.104.0/21
153.61.208.0/20
```